**What Claude Tag project tracking produces**

Claude Tag's project tracking in Slack yields different outputs depending on the prompt sent to `@Claude`. One kind of prompt returns a one-time status digest. Another sets up a scheduled daily digest that keeps posting. A third starts a follow-up that runs until an approval lands. The wording of the Slack message in the project channel decides which of these the user gets.